A labour economist preparing a university lecture wants to show students how an AI model is actually used in different parts of the world and in different lines of work. Anecdotes will not do; she needs a dataset that anyone in the room can look up.

The Anthropic Economic Index suits this purpose. It is a public dataset that tracks how Claude is used along three lines: across countries, across occupations, and across tasks. Its measurements are taken from Claude conversations, so what it describes is usage of Claude specifically.

Because the Anthropic Economic Index is public, she can cite it to her students as an open dataset. To query it, she can add the Anthropic Economic Index plugin to Claude from the Claude marketplace on claude.com.